**Q: I already have a meeting ID from Zoom. What calls let me look the meeting up, change it, remove it, or change its status?**

Three of the four share the path `/meetings/{meetingId}` and differ only by HTTP method, while the status change has its own sub-path. The Zoom Meetings API reference in the Zoom plugin for Claude (anthropics/knowledge-work-plugins) gives them as follows, with each call's operation ID from Zoom's OpenAPI document:

```
GET    /meetings/{meetingId}          meeting
PATCH  /meetings/{meetingId}          meetingUpdate
DELETE /meetings/{meetingId}          meetingDelete
PUT    /meetings/{meetingId}/status   meetingStatus
```

`GET` fetches the meeting, `PATCH` updates it and `DELETE` deletes it. The methods for the two updates differ: updating the meeting uses `PATCH`, but updating the meeting status uses `PUT`. All four belong to the Meetings tag and use the base URL `https://api.zoom.us/v2`.